**How a customer gets linked in Claude Platform Linked billing**

Linked billing, a beta feature of Claude Platform OAuth on the Claude API, lets your product bill Claude API requests to a customer's own Claude organization. The customer approves your app once, and that approval connects their organization to a user profile, a record in your organization that stands for that customer. Three parties take part: the customer's browser, your back end, and `auth.claude.com`.

Linking proceeds in three steps. First, your back end creates the user profile a single time and keeps its ID. Second, when the person clicks the link button, your back end sends a pushed authorization request to `auth.claude.com` and redirects the browser to the approval page. Third, the browser returns with a code. Your back end checks the callback's `state` and `iss`, exchanges the code for a connection ID and OAuth tokens, and stores them.

The second step begins in your own interface. Put a "Link your Claude organization" button wherever customers manage billing or integrations. Its HTML, colors, and logo are supplied ready to copy.

On the approval page, the person signs in to Claude if they are not already signed in, picks an organization, and approves. The list contains only organizations that belong to the signed-in Claude account, and whichever one the person picks is the one that pays. While your app is not yet live, approving has one extra requirement: the approver must also set a spend cap for your app.